**Q: Hi! I want my app to fetch Zoom Phone call recordings and their transcripts. I see both `phone_recording:read` and `phone_recording:read:admin`. What does the admin one give me on top?**

A: Per the classic OAuth scopes reference in the Zoom plugin's oauth skill (`anthropics/knowledge-work-plugins`), `phone_recording:read` lets an app view the user's own call recording information. Its four APIs are Get user's recordings, Get recording by call ID, Download a phone recording and Download a phone recording transcript. `phone_recording:read:admin` is for all users' recording information. It lists those same four APIs and adds two more, Get call recordings and Get meeting recordings, for a total of six. Recording and transcript downloads appear under both scopes.